"If this breaks something, how long do we have to notice?" The question comes from the on-call lead at a tram operator, who is reviewing a plan to withdraw trust from a certificate that the depot-maintenance assistant may no longer need.

There is no time to notice first. On a Claude Enterprise MCP tunnel, once a certificate authority (CA) is revoked, requests fail immediately on any install that still uses it. They keep failing until one of two things happens:

- An Owner adds the CA again.
- The team replaces the CA.

Her rollback plan should name one of these. To avoid needing it during cleanup after a tunnel domain or ID correction, revoke a CA only on the wrong tunnel (the other tunnel that was involved). Compare CA fingerprints first, and keep the CA if another install on that tunnel prints the same one.